Claude in Microsoft Foundry ties speed to the deployment, which changes how a fallback from fast mode works. Fast mode requests there go to a deployment of a fast mode model, such as `claude-opus-5-5-fast`, and leave out `speed`. After a rate limit error, falling back to standard speed means retrying on a deployment of the standard model, in this case `claude-opus-5-5`. No `speed` parameter exists in the request to remove.